A front-end developer built an approval dialog for her company's agent app. For connector tools that the organization had set to require approval, the dialog hid its "always allow" button. After an SDK upgrade the button came back for those tools.

Her dialog read a flag from the TypeScript Claude Agent SDK. Version 0.3.292 had changed the options passed to the `canUseTool` permission callback to carry this value for connector tools an organization set to require approval, so that hosts could hide their "always allow" choice:

```ts
suppressAlwaysAllowRule: true
```

Version 0.3.300 reverted that change. The behaviour she relied on arrived in 0.3.292 and was taken back in 0.3.300, so on the newer version her dialog cannot count on the flag to identify those connector tools.